**`claude_code_security_scan_project_updated`: when `access_via` is missing**

The `claude_code_security_scan_project_updated` activity, returned by the Compliance API endpoint `GET /v1/compliance/activities`, logs state changes to a Claude Code Security scan project. Its `access_via` field, which says how the actor was authorized to make the change, is not always present. It is absent when no project relationship was involved, meaning the project's creation or an automated change. Events recorded before the field was introduced omit it as well.